The **Cloud roles** table on Claude Tag's **Federated agent access** admin page lists connected cloud identities in five columns: **Role**, **Access bundle**, **Allowed hosts**, **Added**, and **Actions**. For a Google Cloud connection, the **Role** column shows the connection's name, with the provider and a **Google Cloud** chip beneath it. The chip also names the service account when the connection acts as one. **Remove** is under **Actions**.